Claude Science is a local application from Anthropic for macOS and Linux, with its UI in the browser. It runs a daemon (a background process) on whichever machine it is installed on: a scientist's laptop, a lab Linux box, a high-performance computing (HPC) login node, or a cloud VM in the organization's tenancy. Files remain on that host and are read in place. Content that the agent reads during an analysis is sent to Anthropic's API as context, subject to the plan's data-use and retention commitments. An OS-level sandbox with deny-by-default network egress controls all other traffic leaving the host.